**Incident review: a Python job reused its tunnel-management token for inference**

*Scenario.* In this teaching example, a team provisioned an MCP tunnel on Claude Platform (research preview) with a Workload Identity Federation token scoped `workspace:manage_tunnels`. A nightly job then used a token with that same scope to call the private MCP server through the Messages API, and it had no access.

*The request was correct.* It followed the MCP connector format in the Python SDK:

```python
import anthropic

client = anthropic.Anthropic()

response = client.beta.messages.create(
    model="claude-opus-5-6",
    max_tokens=1000,
    messages=[{"role": "user", "content": "Greet the nightly job with the hello tool."}],
    mcp_servers=[{"type": "url", "url": "https://echo.YOUR_TUNNEL_DOMAIN_HERE/mcp", "name": "echo"}],
    tools=[{"type": "mcp_toolset", "mcp_server_name": "echo"}],
    betas=["mcp-client-2025-11-20"],
)
```

*A false lead.* One engineer proposed replacing the beta with `mcp-tunnels-2026-06-22`. That beta is for the Tunnels API. A Messages API call to a tunneled server uses an MCP connector beta, and `mcp-client-2025-11-20` is one.

*Cause.* The `workspace:manage_tunnels` scope grants no Messages API access.

*Available fixes.* The request has to be made in the workspace where the tunnel was created, and any of four credentials will do:

- a federation token for that workspace with `workspace:inference` or `workspace:developer`
- a CLI sign-in token for that workspace
- a Developer API key scoped to that workspace
- a Developer API key scoped to the organization, sent with `anthropic-workspace-id` set to that workspace

*Resolution.* The job switched to a federation token for the tunnel's workspace with the `workspace:inference` scope, and the request code stayed as shown.